Manual forward pagination on most Claude Managed Agents (beta) list endpoints is a three-step cycle. Send the request, using the `limit` query parameter to cap the items per page. Read the `next_page` cursor from the response. If it is `null`, there are no more results; otherwise send it as the `page` query parameter of another request.

```
GET /v1/sessions?limit=50
GET /v1/sessions?limit=50&page=<next_page from the previous response>
```